`MCPServerURL` names the MCP server that an OAuth credential in a Claude Managed Agents vault is for, such as `"https://mcp.slack.com/mcp"`. In the Go SDK it is a field of `anthropic.BetaManagedAgentsMCPOAuthCreateParams`, set along with `AccessToken`, `ExpiresAt` and `Refresh`. A pointer to the struct fills the `OfMCPOAuth` variant of `anthropic.BetaVaultCredentialNewParamsAuthUnion`, which is the value of `Auth`. Here `refresh` is an `anthropic.BetaManagedAgentsMCPOAuthRefreshParams` built earlier.

```go
credential, err := client.Beta.Vaults.Credentials.New(ctx, vault.ID, anthropic.BetaVaultCredentialNewParams{
    Auth: anthropic.BetaVaultCredentialNewParamsAuthUnion{
        OfMCPOAuth: &anthropic.BetaManagedAgentsMCPOAuthCreateParams{
            MCPServerURL: "https://mcp.slack.com/mcp",
            AccessToken:  "xoxp-...",
            ExpiresAt:    anthropic.Time(time.Date(2026, time.April, 15, 0, 0, 0, 0, time.UTC)),
            Refresh:      refresh,
        },
    },
})
```